**The duration behind a Managed Agents session's runtime cost**

Runtime cost for a session in the beta Claude Managed Agents API is priced on the seconds in which the session had one or more threads in running status. Concurrency does not multiply that time: if two threads run through the same ten seconds, those ten seconds count once. The cumulative figure is reported in the session usage snapshot, `BetaManagedAgentsSessionUsageSnapshot`, under the optional field `active_seconds`.